Monitoring Claude API usage and cost without writing custom code is possible through partner integrations, and the need points to the partner. Attribution to Jira work items leads to Tempo, and cost tracking and forecasting leads to CloudZero. Querying and visualization through OpenTelemetry is Honeycomb's offering. An agentless setup with out-of-the-box dashboards and alerts comes from Grafana Cloud, while automatic tracing and monitoring comes from Datadog's LLM Observability. Two FinOps platforms complete the list: Harness for cloud and AI cost management, and Vantage for LLM cost and usage observability.